**Q: My parser treats an empty `allowed_scopes` and a null one the same way. They both mean "nothing set", right?**

No, they mean different things. On the `mcp_server_managed_auth_updated` activity in Anthropic's Compliance API, `allowed_scopes` gives the OAuth scopes that enterprise managed authorization (auto-connect) may request for the MCP server after the change. It is one string holding a space-delimited list, not an array.

- Null means no scope restriction is configured, or the server has no managed authorization settings.
- An empty string means a restriction exists and it permits no scopes.

Merging the two would make an unrestricted server look the same as one restricted to zero scopes, so have your parser check for null separately before splitting the string on spaces.